Two engineers on a wind-farm maintenance product disagree about how many tokens their turbine-log agent should get per job. One says 50,000 and the other says 200,000, and neither has any data.

They are sizing a task budget, the advisory token allowance for a full agentic loop, set in `output_config.task_budget`. It is in beta on the Messages API for supported models such as Claude Opus 5.6, with the header `task-budgets-2026-03-13`. The right value depends on how much work their loop does today, so measurement settles the argument:

1. Pick a representative sample of jobs.
2. Run them with no `task_budget` set.
3. For each job, sum `usage.output_tokens` over every request in the loop.
4. Add the tokens of the tool results appended between requests, such as the sensor logs that the tools return.

The per-job totals are the starting point for tuning.